**`action: "decline"` in MCP elicitation**

In the Model Context Protocol (MCP), specification version 2026-07-28, `action: "decline"` tells a server that the user explicitly declined its elicitation request. An elicitation request is a server's request for additional information from the user, shown through the client. Clicking "Reject", "Decline" or "No" are typical ways for a user to produce this response. The `content` field, which carries submitted form data on acceptance, is typically omitted. The value applies to form mode and URL mode requests alike.

```json
{
  "action": "decline"
}
```